`https://platform.claude.com/docs/sdk-versions.json` provides the latest versions of Anthropic's Claude API tooling in JSON format. It covers the `ant` CLI, Anthropic's command-line tool, and the client SDKs for Python, TypeScript, C#, Go, Java, PHP, Ruby, and Rust (in beta). Versions available there include `2.24.0` for the `ant` CLI and `2.25.0` for the Python SDK.